**What do the Claude Code MDM templates actually configure?**

A single key: `permissions.disableBypassPermissionsMode`. Every template in the `examples/mdm` directory of the anthropics/claude-code repository encodes that same minimal example, whether it is the JSON file, one of the macOS files or one of the Windows files. The templates differ in how they deliver managed settings through device management (MDM) tools or Group Policy, and they do not differ in what they set. For more complete example configurations, look in the sibling directory, `../settings` relative to `examples/mdm`. The Claude Code settings reference has the full list of keys. These templates are community-maintained and may be unsupported or incorrect.